The operations director of a small fabrication shop wants an AI tool that covers daily plant work, and she wants to know who will answer if something in it breaks. Claude for Manufacturing is a plugin in Anthropic's GitHub repository anthropics/claude-plugins-official. It has twelve skills for work such as quoting make-to-order jobs, writing nonconformances and 8Ds, diagnosing breakdowns and reporting the morning numbers.

Its README answers her support question directly. The plugin is a reference implementation that is not actively maintained or monitored and does not accept contributions. Issues and pull requests may not receive a response, and the project is provided AS IS, without warranty. If those terms suit her, the README says to install Claude for Manufacturing from the Claude plugin directory and say "set us up", which starts the `onboarding` skill.